**Can I stop Claude Code from eating our organization's rate limits? And I figured per-person spend caps are available in any workspace, right?**

The first is possible. Claude Code usage is rate-limited separately, and an admin can cap the share of the organization's limits it gets. That setting is under Rate limits in the Claude Console, at `platform.claude.com/spending/rate-limits`.

The second assumption needs correcting. Per-user monthly spend limits are supported in exactly one place on Claude Platform: the Claude Code workspace, which Anthropic creates automatically when a member first signs in to Claude Code with a Claude Console account. The default workspace and the workspaces you create yourself don't support a monthly spend limit for each user.